**Q: For an agent with subagents, I've been logging cost from the last Claude API response only. Is that my cost per task?**

It isn't, because it leaves out the subagents. The Claude Cookbook's "Cost Optimization on the Claude API" (August 9, 2026) sums the cost and request count of every Haiku subagent, then adds the Sonnet orchestrator call. In Python, each pass through the subagent loop does this:

```python
line, c, _, n = subagent(f"Claim {claim['id']}: {task}", tools)
cost += c
turns += n
```

After the orchestrator's response `r` arrives, the function finishes with:

```python
return verdict, cost + usage_cost(r.usage, SONNET), turns + 1
```

`subagent` and `usage_cost` are the notebook's own helpers. Counted this way, the saved run's ten-claim eval took 120 requests at about $0.0188 per task.